Each morning Sofia opens VS Code, starts a fresh Claude Code conversation and approves a few commands. She wants those approvals saved for the repository that she works in, so her team's setup stays in one place. In older versions she found herself selecting that same scope again after starting over.

This choice is the permission destination: whether a permission is saved for the project, the user or the session. Claude Code 2.1.45 (February 17, 2026) improved the permission destination choice in VS Code so that it persisted across sessions. From that release, Sofia could pick project once and find the same destination chosen in her next session. The improvement was reported for VS Code. She can check for 2.1.45 or later with `claude --version`.